**Q: Every morning somebody on our team opens the dashboards and types a status summary into Slack. It's usually me, and I'd love to stop. Can Claude Tag take that over?**

Yes. A single Slack message to Claude Tag sets up a standing check that posts every morning, one line per service. Paste this in the channel that receives your alerts:

```text
@Claude every morning at 7, check the service dashboards and post one line per service: green, or what's off and since when.
```

The message carries the schedule, the job and the output format together. The channel needs a Monitoring connection, such as Datadog, Sentry or PagerDuty, so that Claude can read the dashboards.